A financial analyst opens Excel on her Windows laptop after an overnight update. The assistant pane greets her like a stranger: a welcome screen, a request to sign in, and none of last month's conversations.

This is known behavior of the Claude for M365 add-in. After the September and October 2026 Microsoft 365 updates for Windows, Version 2608 and 2609, Office can open the add-in on a new, empty storage folder. Earlier chat history and uploaded skills are then no longer listed, and the Instructions field in Settings is empty. In Outlook, the Writing style field is empty as well. The add-in can ask for sign-in or show its first-run screens again.

Nothing is deleted; the earlier data remains in the folder that Office used before. The same reset can happen after a later update, and Anthropic is working with Microsoft on it.